Marcus, a nonprofit grant writer, has just finished a funding proposal with Claude's help. The board wants a single visual page summarizing it, and he isn't sure where in the app to begin.

He has two easy routes into Claude Design, which builds visual work from a chat. The first stays in the conversation: he types "Make a one-pager from this proposal," or selects Output > Design in the message box. Claude builds the design beside the conversation, and he refines it there.

The second route starts from the Artifacts tab, where he picks a Design template. If his library appears instead, he opens it and selects "Artifacts" when tabs are shown. If the page shows no templates at all, he clicks "New" in the top right.